**Designing an approval dialog with more than yes and no**

Lena, a product designer at a game studio, is sketching the pop-up that level builders see when their Claude agent asks to do something. Testers complain that two buttons are too blunt.

An application on the Claude Agent SDK can respond to a tool request in six ways. The first five are results returned from the approval callback (`canUseTool` in TypeScript, `can_use_tool` in Python):

1. **Approve**: the tool executes as Claude requested.
2. **Approve with changes**: the input is modified before execution.
3. **Approve and remember**: a suggested permission rule is echoed back, so matching calls skip the prompt next time.
4. **Reject**: the tool is blocked and Claude is told why.
5. **Suggest alternative**: the tool is blocked, and the message guides Claude toward what the user wants.
6. **Redirect entirely**: a completely new instruction goes to Claude through streaming input.

Lena can give each one its own control.